**Batch discount or prompt caching: do I have to pick one?**

You can have both. Batch processing on the Claude API, where requests are submitted for asynchronous handling, takes 50% off every token in the request. That includes cache reads and cache writes, so the batch discount stacks with the prompt caching discount. A token read from cache inside a batch costs half of that model's cache-read price.

Two conditions affect your estimate. Cache hits inside a concurrent batch are best-effort, so not every request is assured of the cached rate. Results also arrive asynchronously within 24 hours, which suits unattended jobs, while user-facing work should stay synchronous.